**Reading organization and compliance review data with the Anthropic Python SDK (beta)**

Several resources under the `client.beta` namespace of the Anthropic Python SDK expose a single read call. The simplest belongs to the organization itself. `client.beta.organization.retrieve()` accepts no arguments at all, because the path it requests, GET /v1/organizations/me, contains no identifier to fill in. The result is a `BetaOrganization` object.

Two compliance review resources are similarly narrow, and they are narrow in opposite ways. Notices can be listed but not fetched one at a time: `client.beta.compliance.review.notices.list(**params)` is the only method on that resource, and it sends GET /v1/compliance/review/notices. Items work the other way round. `client.beta.compliance.review.items.retrieve(item_id)` is the sole method there; it sends GET /v1/compliance/review/items/{item_id} and gives back one `BetaComplianceReviewItem`.

```python
def read_beta_data(client, item_id, **notice_params):
    org = client.beta.organization.retrieve()
    notices = client.beta.compliance.review.notices.list(**notice_params)
    item = client.beta.compliance.review.items.retrieve(item_id)
    return org, notices, item
```

A `list` method returns a page object, and the SDK uses two page types for these beta resources. The notices call returns `SyncPageCursor[BetaComplianceReviewNotice]`. The same `SyncPageCursor` type comes back when listing external keys, federation issuers, federation rules, the workspaces of a federation rule, and service accounts. Two organization resources differ: listing `client.beta.organization.api_keys` or `client.beta.organization.invites` yields a `SyncPage` instead.